**`aws/aws-sdk-php` and `google/auth` in the Anthropic PHP SDK**

`aws/aws-sdk-php` and `google/auth` are soft dependencies of the Anthropic PHP SDK, meaning extra packages that are each required by a particular platform client. `aws/aws-sdk-php` is required by `Anthropic\Aws\Client`, the client for Claude Platform on AWS. `google/auth` is required by `Anthropic\GoogleCloud\Client`, the client for Claude Models on Google Cloud (Anthropic managed). Both of those clients are in beta.